Subscribers on Pro, Max, and Ultra plans can decide which model and which effort level they work with in Claude Duet, and members of Team plans can do the same where their organization permits it. Anthropic announced this on December 21, 2026, in the Claude changelog entry titled "You can now choose a model and effort level in Claude Duet."